**Using top-level `await` in a CommonJS project**

A CommonJS codebase can hold an agent script with top-level `await` while staying CommonJS everywhere else. The trick, when adding the TypeScript Claude Agent SDK to such a project, is the file name: `agent.mts` in place of `agent.ts`. tsx, the tool that executes TypeScript files directly, handles a `.mts` file as an ES module. Both the SDK and tsx need to be installed in the existing project:

```bash
npm install @anthropic-ai/claude-agent-sdk
npm install --save-dev tsx
```